Several employees tell help-desk technician Omar that a Claude plugin is being offered differently than last week, though none of them touched a setting. He searched the records of users switching plugins on and off and found nothing.

Omar was reading the wrong activity types in the Compliance API activity feed. `claude_plugin_enabled` and `claude_plugin_disabled` record what a user did for their own account. An administrator's decision is a separate type: `plugin_installation_preference_updated` records that an org admin changed the installation preference for a plugin.

```
GET /v1/compliance/activities?activity_types[]=plugin_installation_preference_updated
```

In this activity, `marketplace_id` and `plugin_name` are non-optional strings, unlike the nullable fields of the same names on the enable and disable activities. Omar can therefore rely on that pair to find the plugin, then read `actor` to see who made the change.